The AI Tool Handoff Summary template in the `ai-tool-handoff` skill finishes with two totals placed below its Results table. One states how many findings were added to diligence issues, and the other states how many consents were added to the closing checklist. The skill, which hands clause extraction to Luminance or Kira and checks the output, is in the corporate-legal plugin of Anthropic's claude-for-legal repository.

```markdown
**→ [N] findings added to diligence issues**
**→ [N] consents added to closing checklist**
```